Reading across matters has a single stated exception in the `matter-workspace` skill of the litigation-legal plugin, published in Anthropic's claude-for-legal repository. By the skill's own account, it never does so unless one setting in the practice-level CLAUDE.md, the plugin's practice profile, has the value `on`. That setting is named `Cross-matter context`.